**Calling the Elasticsearch Python client without `body=`**

Tobias copied an old snippet that bundles everything into one `body=` dictionary, and his script tries to create the index on every run. He wants a cleaner pattern for the keyword side of his Claude retrieval pipeline.

The Contextual BM25 code in the Claude Cookbook guide "Enhancing RAG with contextual retrieval" (September 13, 2024) drops `body=` and passes arguments directly to the Elasticsearch Python client. Contextual BM25 is keyword ranking over a chunk and its generated context. The index is created only when `indices.exists` returns false, with `settings` and `mappings` as separate arguments. Searches pass `query` and `size` the same way.

```python
if not self.es_client.indices.exists(index=self.index_name):
    self.es_client.indices.create(
        index=self.index_name,
        settings=index_settings["settings"],
        mappings=index_settings["mappings"],
    )

response = self.es_client.search(
    index=self.index_name,
    query={
        "multi_match": {
            "query": query,
            "fields": ["content", "contextualized_content"],
        }
    },
    size=k,
)
```

The guide's Docker setup runs the `elasticsearch:9.2.0` image.